**What Form Design & Copy drafts, and from which inputs**

Form Design & Copy, the Automations.app plugin in the Claude plugin marketplace, works from two inputs: the user's website URL and, optionally, a brand kit. Its listing names seven kinds of form that it drafts from them: lead capture, email signup, contact, quote request, demo, booking, and event registration. Of the two inputs, only the brand kit is marked as optional.